**Two edits, one repaired, zero change in drops**

Consider a request to Claude Haiku 5.5 on the Claude API that both re-renders `system` and removes an earlier text block. Preserved thinking invalidates `thinking` blocks after an edit to sent history. The developer stops the re-rendering, replays the conversations with the probe and sees identical breaks. The repair may be entirely correct, because the drop count cannot fall while the removal still occurs between the two requests where the conversation first broke. The evidence to consult instead of rolling back is the pair diff, produced by `prefix_diff.py`.